To compare competing kitchen appliances for a buying-guide site, a developer wrote a Python script that launches a separate agent run per product and glues the outputs together. Claude Managed Agents (beta) can replace that orchestration code: an agent whose roster (its list of delegation targets) is `{"type": "self"}` hands independent sub-tasks to copies of itself. In the Python SDK, the `multiagent` argument goes to `client.beta.agents.create(...)` beside `name`, `description`, `model`, `system` and `tools`:

```python
agent = client.beta.agents.create(
    name="Appliance researcher",
    description="Compares appliances. A copy can be spawned to own one product.",
    model="claude-opus-5-6",
    system="Delegate each product to a copy of yourself, then verify and combine their reports. When a request needs dozens of sources read, start a workflow run.",
    tools=[{"type": "agent_toolset_20260401",
            "default_config": {"permission_policy": {"type": "auto"}},
            "configs": [{"name": n, "enabled": True} for n in ("web_fetch", "web_search")]}],
    multiagent={"type": "multiagent_20261001",
                "subagents": {"type": "enabled", "predefined_agents": [{"type": "self"}]},
                "workflows": {"type": "enabled"}},
)
```

The SDK sets the `managed-agents-2026-04-01` beta header automatically.